**Three recipes for batches and files in the Anthropic Ruby SDK**

Each recipe assumes `anthropic = Anthropic::Client.new`.

**Recipe 1: read two pages of message batches and stop.** List results from the Claude API arrive in pages. `page.data` holds the items of the current page, `page.next_page?` says whether another follows, and `page.next_page` returns it.

```ruby
page = anthropic.messages.batches.list(limit: 20)
page.data&.each { |batch| puts(batch.id) }

if page.next_page?
  page = page.next_page
  page.data&.each { |batch| puts(batch.id) }
end
```

These two methods suit cases that need granular control. To visit every item instead, `page.auto_paging_each` fetches pages for you.

**Recipe 2: upload text under a chosen name and type.** Wrap the contents in `Anthropic::FilePart` and set `filename:`, `content_type:`, or both.

```ruby
file = Anthropic::FilePart.new(
  File.read("/path/to/file"),
  filename: "notes.txt",
  content_type: "text/plain"
)
file_metadata = anthropic.files.upload(file: file)
```

The `file:` parameter also takes raw contents, a `Pathname`, a `StringIO` or a raw `IO` descriptor. The last of these turns off retries: the library can't determine whether it holds a file or a pipe, and a pipe can't be rewound.

**Recipe 3: pull a field out of the result.** Parameter and response objects inherit two ways to do this from `Anthropic::Internal::Type::BaseModel`.

```ruby
file_metadata => {id: id}   # pattern matching, for known fields
puts(id)
puts(file_metadata[:id])    # bracket access, for any field
```

Bracket access reaches fields unknown to the SDK as well, whereas pattern matching destructures the fields that it knows.